**Existing viewer preference for Claude eval input review**

The existing-viewer preference says where to put a Claude app eval's inputs when they need approval: in whatever the reviewer already uses to look at prompts and transcripts. That could be a viewer, a notebook they like, or a markdown convention. It takes priority over the default, which is a markdown file with a table and a section per case. The reason is practical, since the review only works if the reviewer actually reads the inputs.